Difficulty headroom is read from the spread of results an eval has already produced, according to Claude Platform's eval health checklist, so the check applies when results exist. Both ends of the range are warnings. At the top, a baseline of roughly 95% or more means the eval cannot discriminate among strong variants. At the bottom, scores of about 0% for everything point more often to a bug in a case or in the grader than to a task that is truly impossible.